`contact_center:patch:queue_operating_hours:admin` is the OAuth scope listed for the Zoom Contact Center endpoint "Update a queue's operating hours" in the Zoom plugin's granular scopes reference. Its action word is `patch`, unlike update scopes such as `contact_center:update:queue:admin`. The read side of the same resource is conventional: "Get a queue's operating hours" needs `contact_center:read:queue_operating_hours:admin`.